**`client.Beta.Deployments.List` in the Anthropic Go SDK**

`client.Beta.Deployments.List` lists deployments. It is a beta method of the Anthropic Go SDK (anthropic-sdk-go) with two arguments, a `context.Context` and an `anthropic.BetaDeploymentListParams` value, and no positional ID. The request it makes is GET /v1/deployments. What it returns is a `*pagination.PageCursor[anthropic.BetaManagedAgentsDeployment]`, a paginated result of deployment objects, alongside an error.

```go
// params is an anthropic.BetaDeploymentListParams value
page, err := client.Beta.Deployments.List(ctx, params)
```